# Where an MCP Extensions Track SEP is proposed

An extension repository is not the place to propose a Model Context Protocol (MCP) Extensions Track SEP. Like the other proposals (SEPs) seeking formal review, it takes the form of a pull request in the `modelcontextprotocol/modelcontextprotocol` repository on GitHub, which is the MCP specification repository. That pull request is the target of the link in the proposal's formal review entry in the SEP review queue.